Hannah trains staff at an architecture firm. After a workshop on a Claude plugin, she planned to email a survey asking who had switched it on and who had turned it off again.

With help from a developer, she can get that from the Compliance API activity feed (`GET /v1/compliance/activities`). A `claude_plugin_enabled` activity is logged when a user enables a plugin for their own account, and `claude_plugin_disabled` is logged when a user disables one for their account. The `actor` shows who did it.

Both types carry `plugin_id`, `plugin_name` and `marketplace_id`, the identifier of the marketplace the plugin was installed from. All three fields are optional and may be null, so a tally grouped by any of them needs a bucket for records with no value. Filtering `activity_types[]` to these two types keeps the rest of the feed out.